Changing what was said three turns ago has a side effect on Claude Fable 5.2. When an application edits an earlier turn of a conversation with `claude-fable-5-2`, for example to fix the wording of an old user message, thinking blocks are invalidated. Anthropic describes this behavior under the name preserved thinking, which is the topic to read before writing code that alters conversation history.